While onboarding as operations manager at a publishing house, Priya notices that conversations from the company's earliest days with Claude are still there. She had assumed old chats expired after a while and asks whether something is broken.

Nothing is broken. On a Claude Enterprise plan, chat and project data is kept indefinitely by default, and that stays true until the organization sets a custom retention period, meaning a limit on how long Claude stores that data after its last activity. If the publishing house wants old material to expire, an Owner or Primary Owner has to set a period of at least 30 days. Saving that setting immediately deletes whatever is outside the period, with no way to recover it.